**Q: IAM permissions for the Claude apps gateway on Bedrock?**

The AWS principal that the Claude apps gateway uses for its Amazon Bedrock upstream needs two actions:

- `bedrock:InvokeModel`
- `bedrock:InvokeModelWithResponseStream`

Grant both on two sets of resources: the `inference-profile/us.anthropic.*` ARNs and the underlying `foundation-model/anthropic.*` ARNs. Covering only the inference profiles, or only the foundation models, falls short of the requirement.

IAM is not the whole job. The AWS account must also have submitted Anthropic's one-time use case form, which you reach from the Model catalog in the Bedrock console. These permissions belong to the gateway, which holds the upstream credential, so developers using Claude Code sign in through your identity provider instead.